**I'm nervous about letting an AI near my ad budget. If I have Adspirer Retail Media Ads build a campaign, it won't start running until I say so, correct?**

That's correct, going by the plugin's listing on the Claude marketplace. New campaigns that Adspirer Retail Media Ads creates start paused, and the listing says that as a result "nothing goes live without you." The division of work that it describes leaves the decisions with the user, who sets the strategy and approves the moves. A campaign that the plugin builds for Amazon Ads or Walmart Connect therefore begins in a paused state, not a live one.